Arjun added backup models to his Claude Code settings, restarted, and ran `/status` to confirm the change. He sees his usual model and no mention of the backups, so he concludes that the edit didn't work and starts rewriting it.

The silence is normal. Claude Code doesn't confirm a fallback model chain at startup, and `/status` doesn't display it. The first visible sign that a fallback is configured is the notice shown in an interactive session when Claude Code switches models, for example because the primary model is overloaded.

To check his setup, Arjun should reread the configuration itself. The setting is an array:

```json
{
  "fallbackModel": ["claude-sonnet-5", "claude-haiku-5-5"]
}
```

He should also check how he launches Claude Code, since a `--fallback-model` flag takes precedence over this setting. Entries that `availableModels` doesn't permit are dropped when the chain is read.